**Comparison: four plugin listings in the Claude marketplace**

The Plugins page of the Claude marketplace (claude.com/marketplace/plugins) gives each plugin a short description. Four of those descriptions are set side by side here by product, purpose and named detail.

| Listing | Product named | Stated purpose | Details named |
|---|---|---|---|
| CrowdSec skill | CrowdSec | Installing, configuring, operating and debugging | cscli, LAPI/CAPI, hub and bouncers, among others |
| Val Town plugin | Val Town | Building and deploying | The Val Town MCP server, plus platform skills such as HTTP vals, cron/intervals and SQLite |
| Informatica plugin | Informatica Intelligent Data Management Cloud | Governed catalog discovery | The product and purpose only |
| Client meeting plugin | No single product | Meeting prep, follow-up and briefs | "the tools you already use" |

The CrowdSec and Val Town entries are the most detailed of the four. The first calls itself an operational skill and lists the parts of CrowdSec that it deals with. The second says that it bundles an MCP server together with skills for the Val Town platform.

The Informatica entry is the shortest, at one sentence: "Governed catalog discovery for Informatica Intelligent Data Management Cloud."

The client meeting entry differs from the other three because it describes a workflow. It helps a user prepare for meetings with clients, deal with the follow-up afterward, and put briefs together, drawing on tools that the user already has.